An admin deciding whether a Claude rollout can move on to Scale and Monitor can run a short check. Is there a defined process handling connector and governance requests? Has each department held its skills workshop, with most attendees either building a skill or adopting one? Can every onboarded department point to a plugin that is maintained and has a named person as owner? Three yes answers satisfy the exit criteria for Phase 2 of the rollout, the Expansion phase.